**Privacy protection patterns in the Zoom plugin's Form Completion Assistant**

The Form Completion Assistant use case, in the partner-built Zoom plugin of Anthropic's knowledge-work-plugins repository, sets out three privacy protection patterns for assisting customers with forms through the Zoom Cobrowse SDK. Full masking hides sensitive fields completely and carries the label "Recommended". Partial masking reveals part of a value, such as its last 4 digits. Contextual masking changes which fields are masked according to the step of the form.